Three workspaces serve a bike-repair booking tool, and the developer wants a monthly dollar ceiling on each one plus another for the whole company. He wonders whether he must enter notification addresses four times, and whether "everyone with admin access" can be picked as a group.

On Claude Platform on AWS, each spend limit requires at least one email recipient, added before setting the limit on the Claude Console **Spend limits** page. One address in **Email recipients** under **Organization limit** covers both kinds of limit, so a single entry meets the requirement for all four. If he only wanted a workspace limit, a recipient under **Workspace limits** would be enough.

The group option doesn't exist: role-based recipients, such as all admins, aren't available on Claude Platform on AWS. He has to enter actual email addresses.